An on-call engineer must look over fifty test prompts for a Claude-powered runbook assistant, many of which contain pasted shell snippets. The team has no usual viewer for prompts, and the developer needs a readable layout.

The default for reviewing the inputs of an eval (a scored test of the app) is one markdown file. It opens with a table of `id`, `tags`, `expected` and the path of any attached file. One section per case follows, with the input text in a fenced block.

`````markdown
| id | tags | expected | file |
|---|---|---|---|
| disk-01 | storage | suggests log rotation | cases/df.txt |

## disk-01
````
Disk is full again:
```
/dev/sda1 100%
```
````
`````

Each fence must be longer than any run of backticks inside that case's text. Here the input contains three backticks, so the fence uses four, and the pasted snippet cannot close it.